**Which release added `organization_url_fetch_disabled`?**

*I'm tracing when two things reached the Anthropic Python SDK: the `organization_url_fetch_disabled` error code and an analytics listing for the new projects experience. Same version or different ones?*

They came together in version 2.17.0, dated 2026-12-03. That release added the `organization_url_fetch_disabled` error code, and it added the analytics list of projects in the new projects experience, which was in beta. Take care not to confuse the error code with two similarly named ones that arrived later: `organization_mcp_servers_disabled` and `organization_media_urls_disabled` were added in version 2.23.0 on 2026-12-18. For the URL fetch code and the beta projects list, 2.17.0 is the minimum version.